One or two is the most embedded supports that a single problem may carry on a differentiated math worksheet. The count includes organizers, sentence supports and hint text printed with each problem. It leaves out whatever sits at the top of the page, like a vocabulary box, and whatever the teacher provides in person, like conferring prompts or manipulatives on request. A sentence support therefore counts when embedded in the problems and does not count in the header. Anthropic's `k12-lesson-differentiation` skill calls this limit the scaffold density cap in its math reference.